**Q: When math-olympiad runs on Haiku, how many checkers have to agree before a proof passes or gets thrown out?**

Under the Haiku defaults in `model_tier_defaults.md`, the math-olympiad skill (a competition math plugin in anthropics/claude-plugins-official) has a vote budget of 7 verifiers. The thresholds are 5 confirms to accept a proof and 3 refutes to reject it. Voting uses the pigeonhole exit, a rule that stops once the outcome is decided.

The refute threshold of 3 is deliberately higher than the Sonnet tier's 2. According to the file, Haiku verifiers are individually noisier, and the higher bar accounts for that. Its own wording is "don't let 2 confused Haikus kill a correct proof."